**`client.beta.organization.federation.issuers.create()`**

`federation.issuers.create()` registers a token issuer for workload identity federation (WIF) in the Claude Admin API. For GitHub Actions, the Anthropic Python SDK call passes a `name`, the `issuer_url` and a `jwks` setting:

```python
issuer = client.beta.organization.federation.issuers.create(
    name="github-actions",
    issuer_url="https://token.actions.githubusercontent.com",
    jwks={"type": "discovery"},
)
```

The returned `issuer.id` is what a federation rule later takes as `issuer_id`. An `org:admin` OAuth token is required, since API keys are rejected, and the method is in SDK releases from August 26, 2026 on.